A two-person team runs a travel-planning app whose agent builds itineraries. They keep finding out from customer emails that an itinerary stalled hours earlier. One of them has started refreshing a dashboard during lunch.

Claude Managed Agents (beta) sends webhooks, which are notifications delivered to the team's server, when a session needs attention. The team subscribes to the relevant ones, such as `session.status_idled` for sessions that go idle and `session.status_terminated` for sessions that terminate. Their handler verifies the signature on each delivery.

Webhooks alone leave a gap, because a delivery can be missed. The team therefore adds a scheduled job that lists their sessions and checks the idle ones. An itinerary that stalled while its notification went astray then turns up on the next scheduled pass.